**Q: I'm new to the Anthropic Go SDK. I need to make an environment and later see all the ones I have. Where do I start?**

Both operations are under `client.Beta.Environments`, which is part of the beta namespace of the Anthropic Go SDK. `New` creates an environment by sending POST /v1/environments, and it returns a `*anthropic.BetaEnvironment`. `List` sends GET /v1/environments and returns a paginated `*pagination.PageCursor[anthropic.BetaEnvironment]`.

```go
// newParams is an anthropic.BetaEnvironmentNewParams
env, err := client.Beta.Environments.New(ctx, newParams)

// listParams is an anthropic.BetaEnvironmentListParams
page, err := client.Beta.Environments.List(ctx, listParams)
```

Neither method takes an ID argument, only the context and its own params type. Each one also returns an `error` as its second value.